Deleting a transcript is up to you: a Claude Managed Agents session is a stateful resource, so its transcript stays in place until removed, including when the session mounted a GitHub repository. Zero data retention (ZDR) eligibility extends only to self-hosted Managed Agents under Legacy ZDR. Availability is at beta level on Claude Platform on AWS, on Claude Models on Google Cloud (Anthropic managed), and on the Claude API, under the header `managed-agents-2026-04-01`.